The sec-default README states bounds on what this Claude Code mod remembers of the model's calls when it stops a person's mod from running them early. Not covered are calls older than the newest 256, what an input holds past its first 10,000 values, and what a held child was sent ahead of its newest 65,536 characters. A reload of the plugin forgets what it remembered. The model's text and thinking are not calls, and the rules asked are the session's, not a subagent's own.